Opening, quoting and embedding are all ruled out for certain files when a session proposes round-by-round changes to a Claude app in an eval hillclimb. Linking is the permitted alternative, and a results page written in addition to `report.html` uses it. A judge's explanation for a held-out case, for example, shows up on that page as a file link with none of its text. The files covered are test-split transcripts, test-split artifacts and test-split judge explanations.